A report-drafting agent for a marketing agency saves documents through a tool, passing the entire draft as a parameter. The tool's reply is a one-line confirmation. The developer turned on automatic removal of old tool output and found the prompt still bulky, because the long drafts sit in the calls themselves.

This follows from a default in context editing, the beta Claude API feature enabled with the header `context-management-2025-06-27`. Its tool result clearing strategy, `clear_tool_uses_20250919`, clears only tool results unless told otherwise. The tool calls, meaning the tool use parameters that Claude sent, remain in the prompt.

Setting the strategy's `clear_tool_inputs` option to `true` changes that, so the API clears both tool results and tool calls. For this agent, the setting targets the old drafts that account for the bulk. An agent whose inputs are short and whose results are large can leave the default alone.